Claude Opus excels at working independently on complex projects over extended periods. It can manage processes made of many steps and navigate different requirements without much human intervention. Opus is the most intelligent of Claude's three model families, the others being Sonnet and Haiku, and that intelligence is paired with moderate latency and higher cost.